A 404 `not_found_error` is what the Messages API returns on the Claude API when a request names a retired Claude model. Retired is the lifecycle state in which Anthropic has made a model unavailable for use, and requests to a model in that state fail. This differs from the Deprecated state, in which the model remains functional although Anthropic no longer recommends it.